**Q: We're kicking off an AI-native SDLC initiative. Who needs to agree on goals, and how many metrics should we track?**

Step 1 of Anthropic's "The path to an AI-native SDLC" (December 17, 2026) is to agree on overall targets. Engineering, security, product and release must be aligned on the same targets and desired outcomes, or teams can start working at cross purposes. Stage-specific goals are allowed too, but overall targets help focus effort and scope. For measurement, the authors advise picking one number for speed and one for quality. The speed number identifies the bottleneck. The quality number ensures that additional speed doesn't come from reducing the integrity of the final output.